**When a pending compaction is skipped in the Anthropic Ruby SDK**

A pending compaction, a summary scheduled with `#compact_before_next_turn` in the Ruby SDK's beta tool runner (`compact-2026-09-04` beta), is skipped with a warning if the run ends on a turn cut short with tool calls that never ran, for example `stop_reason: :max_tokens`. With the resumption beta, the same goes for a turn whose last complete block is thinking or a server tool's call or result, unless you appended a message to the thread after it. It is also skipped if the run stops at `max_iterations` or you `break` out of the block.